A static-site hosting company ships a deploy command that customers often run on a remote machine over SSH. The browser is on the customer's laptop, so the Claude login redirect never reaches the command. A developer proposes a prompt: "Paste the address from your browser here."

Sign in with Claude (beta) rules that prompt out. An app that waits for the sign-in's result must never let anyone paste in the callback's URL, or a code taken from the callback. The callback is the redirect from `auth.claude.com` that carries the one-time code. The rule applies to both routes: when the app runs the sign-in itself, and when it opens the developer's own login page.

For a CLI over SSH, the user forwards the port of the local redirect URI. The deploy command then receives the callback with nothing pasted.